**The mounted drive prompt and relative targets**

The mounted drive prompt in Claude Code, which appears on macOS, Linux and WSL for a recursive `rm` or `/*` removal of a listed mounted drive path, counts a relative target from your working directory. Take this command, run while you work in `/Volumes/USB`:

```bash
rm -rf build
```

Its target is `/Volumes/USB/build`, which matches the listed shape `/Volumes/<drive>/<name>`, so the command gets the prompt with the reason `Dangerous rm operation on mounted drive path: <path>`.